During a Claude session, there are two manual ways to call up a finance Skill: type "/" or click the "+" button. Manual invocation is optional, since Skills are also applied when relevant. This is how Anthropic's financial services plugins behave after they are added, and no separate activation step is needed because the plugins turn on automatically.